**Questions and answers: scoping, analysis and charts in `/analyze`**

*What is `/analyze`?*
It is a skill in the Data Analyst plugin from Anthropic's knowledge-work-plugins repository. The skill consists of instructions that direct Claude in answering data questions written in natural language.

*What does Claude settle before touching any data?*
The opening step has Claude parse the question and determine three things. One is the complexity level: quick answer, full analysis or formal report. Another is the data requirements, which are the tables, metrics, dimensions and time ranges needed. The third is the output format, chosen from a number, a table, a chart, a narrative or some combination of these.

*What does the analysis step involve?*
Four kinds of work are listed. Claude calculates the relevant metrics, aggregations and comparisons. It identifies patterns, trends, outliers and anomalies. It compares across dimensions, with time periods, segments and categories given as examples. When the analysis is complex, it divides the problem into sub-questions and addresses each of them.

*Does every answer include a chart?*
No. Visualization is the last step and carries a condition: it applies when a chart would communicate the results more effectively than a table.

*How is the chart chosen and produced?*
The skill points Claude to a second skill, `data-visualization`, to select the right chart type. Claude then either generates a Python visualization or builds the chart into an HTML dashboard, following visualization best practices for clarity and accuracy.